**Still on Claude Haiku 4.5 and Opus 4.6. Must we upgrade to stream thinking summaries?**

*Q: I thought only the newest Claude models could stream a summary of their reasoning.*

A: No upgrade is needed, because both of those models are supported. Streaming thinking summaries, which shows a summary of Claude's thinking and then the answer, works on these model IDs:

- Fable: `claude-fable-5-2`, `claude-fable-5-1`, `claude-fable-5`
- Mythos: `claude-mythos-5-2`, `claude-mythos-5-1`, `claude-mythos-5`, `claude-mythos-preview`
- Opus: `claude-opus-5-6`, `claude-opus-5-5`, `claude-opus-5`, `claude-opus-4-8`, `claude-opus-4-7`, `claude-opus-4-6`, `claude-opus-4-5-20251101`
- Sonnet: `claude-sonnet-5-6`, `claude-sonnet-5-5`, `claude-sonnet-5`, `claude-sonnet-4-6`
- Haiku: `claude-haiku-5-5`, `claude-haiku-4-5-20251001`

If you later move to Claude Opus 5.6 or Claude Sonnet 5.6, expect the summary to arrive only after the reasoning ends.